**First-break turn and fix priority under preserved thinking**

The first-break turn is the point at which a Claude API conversation first replays a `thinking` block whose preceding history has been edited. On preserved-thinking models such as Claude Fable 5.1, one edit invalidates every thinking block after it, so a conversation with an early first-break turn loses more blocks than one that breaks late. This drives the order of fixes. A cause that breaks every conversation at turn 2 is repaired before a cause that breaks a tenth of conversations at turn 30.